**Catching request fields a gateway hasn't kept up with**

Claude Code releases can introduce request body fields and `anthropic-beta` header values that earlier versions didn't send. If an organization's LLM gateway, which sits between Claude Code and the model provider, doesn't pass these along unchanged, requests can fail once developers update. An administrator finds this early by trying the new release against the gateway and watching the results. The signal to check for during that test is a `400` error whose message names a new field.